**Q: Code review question on a Go agent: the loop around `NextMessage` only checks `err`. Is that enough?**

It also needs a `nil` check on the message, because that is how the Go SDK's beta tool runner signals that the conversation is complete. The full shape looks like this:

```go
runner := client.Beta.Messages.NewToolRunner(
	[]anthropic.BetaTool{getWeather},
	anthropic.BetaToolRunnerParams{
		BetaMessageNewParams: anthropic.BetaMessageNewParams{
			Model:     anthropic.ModelClaudeOpus5_6,
			MaxTokens: 1024,
			Messages: []anthropic.BetaMessageParam{
				anthropic.NewBetaUserMessage(anthropic.NewBetaTextBlock("Weather in Austin?")),
			},
		},
		MaxIterations: 10,
	},
)

for {
	message, err := runner.NextMessage(ctx)
	if err != nil {
		log.Fatal(err)
	}
	if message == nil {
		break
	}
}
```

`NewToolRunner` takes the tool slice first and the runner parameters second, with `MaxIterations` bounding the loop. Each pass handles a non-nil `err` first and then breaks on `message == nil`.